**Quiz: predict what the compiler does (Anthropic C# package 13.1.0, beta Messages types)**

The package has two Messages namespaces. `Anthropic.Models.Messages` serves `client.Messages.*`, and `Anthropic.Models.Beta.Messages` serves `client.Beta.Messages.*`. Answer each question before reading on.

**1. A file has the two imports below and mentions `Effort`. What happens?**

```csharp
using Anthropic.Models.Messages;
using Anthropic.Models.Beta.Messages;
```

The build fails with CS0104. `Effort` is one of the unprefixed names, and importing both namespaces makes those names ambiguous. Importing the beta namespace alone is the safest choice for beta code.

**2. The imports change as follows. Which class is a bare `MessageCreateParams`?**

```csharp
using Anthropic.Models.Beta.Messages;
using NonBeta = Anthropic.Models.Messages;
```

It is the beta class. The non-beta one is reached as `NonBeta.MessageCreateParams`, and the ambiguity is gone.

**3. Which type does `client.Beta.Messages.Create` take, and which does it return?**

It takes `MessageCreateParams` from the beta namespace, with no prefix, and returns `BetaMessage`.

**4. Sort these beta-namespace concepts by prefix: user message param, token-count params, speed, tool-use block, display.**

Prefixed: `BetaUserMessageParam` and `BetaToolUseBlock`. Unprefixed: `MessageCountTokensParams`, `Speed` and `Display`. Message types, block types and all block param types get the prefix. The two params classes, `Speed`, `Display`, `Effort` and helper unions such as `Tool` and `ContentBlock` do not.

**5. Since an unprefixed `ContentBlock` exists in the beta namespace, is it the element type of a beta reply's `Content`?**

It is not. The blocks of a beta response are `BetaContentBlock`.